**Q: Building a directory page for our Claude Enterprise org: people, what their roles permit, and who's in each group. One read permission or several?**

Two. Admin API user management divides into a members pair and a groups pair on an Enterprise Admin API key:

* `read:members` and `write:members` deal with members, invites, and roles.
* `read:rbac_groups` and `write:rbac_groups` deal with groups.

For your page, `read:members` lists and looks up people and invites, and it reads roles along with their permissions. The list of who belongs to a group comes from `read:rbac_groups`, even though the entries are members. A read-only directory needs neither write scope. The primary owner has to select these, as organization owners can choose only Compliance API scopes.